Update User is the Claude API endpoint that updates a member's organization role. It is called with the HTTP method POST on the path `/v1/organizations/users/{user_id}`, where `{user_id}` stands for the ID of the User being changed. The request body carries the new role in a parameter named `role`. Which roles the endpoint accepts depends on the type of organization: Console and API organizations have one set of accepted values, and Claude Enterprise organizations have another.

```
POST /v1/organizations/users/{user_id}
```